Adding a new product to a Squarespace store from Claude involves one of three tools, split by the type of product. A gift card corresponds to `squarespace_create_gift_card_product`, a service corresponds to `squarespace_create_service_product`, and a physical item corresponds to `squarespace_create_physical_product`. These three product-creation tools belong to the Squarespace plugin listed in the Claude marketplace.